Inequitable conduct, prosecution laches and assignor/licensee estoppel are unenforceability grounds marked as attorney-only flags on a patent invalidity chart. They close a list of additional items to flag: means-plus-function structure (§112 ¶ 6), definiteness under *Nautilus* (§112 ¶ 2), written description and enablement under *Amgen Inc. v. Sanofi*, 598 U.S. 594 (2023) (§112 ¶ 1), and §101 under *Alice*, 573 U.S. 208 (2014) and *Mayo*, 566 U.S. 66 (2012). Claude is given this list in Step 6 of `/claim-chart`, a skill from Anthropic's claude-for-legal repository.